The Enterprise Search plugin in the Claude marketplace treats all of a company's tools as one searchable knowledge base. Its listing names seven kinds of tool that a single query covers: chat, email, cloud storage, wikis, project management, CRM and ticketing. These are searched simultaneously, so the user does not move from app to app to locate an answer.